Over months of work on a data pipeline, Leila has watched Claude Code build up remembered notes about her project. Some describe a database schema she replaced long ago, and she has been adding dates to notes by hand. She would also like to choose the folder where those notes are stored.

Two March 2026 releases address these wishes. Claude Code 2.1.75 (March 13, 2026) added last-modified timestamps to memory files, which help Claude reason about which memories are fresh and which are stale. One day earlier, Claude Code 2.1.74 (March 12, 2026) added the `autoMemoryDirectory` setting, which configures a custom directory for auto-memory storage. Leila can set `autoMemoryDirectory` to the folder she prefers, and she needs version 2.1.75 or later to have both features.